The `browser_state` block, which reports open tabs for the Claude API's browser use tool (`browser_toolset_20260801`), has three placement rules. It may appear only in a result that answers a call to a browser member tool, such as `navigate` or `list_tabs`. It may appear at most once in each `tool_result`. It must never appear in a result that has `is_error: true`. To signal that there is no tab state to report, your application omits the block.